An old chatbot for a public library's website has run untouched for a long time. A volunteer developer wants to bring its Claude API integration up to date. His plan is to change things one at a time and see what breaks.

Trial and error is unnecessary, because the Claude API is versioned and migration guides exist. The versioning page gives a migration guide URL for each version. He identifies the version that the chatbot should move to, takes that version's guide URL from the page, and works through the guide.

The page can be read from a terminal, since Claude Platform docs URLs ending in `.md` return Markdown:

```bash
curl https://platform.claude.com/docs/en/api/versioning.md
```